Yuki runs long Claude Code sessions on a large codebase and worries that each add-on she installs makes every message heavier. She has been avoiding new ones because she can't tell what they cost.

For plugins in Anthropic's official marketplace, the plugin details pane in Claude Code can show **Context cost**, which gives two token estimates. **Every turn** is what the plugin adds to each message she sends. **When invoked** is what its skills and agents add once Claude loads them. The first number tells her the standing overhead, and the second tells her the cost of actually using the plugin's parts.

To see the estimates, she runs `/plugin` in a terminal session and opens the plugin from the **Marketplaces** tab. The pane can also show **Last updated**, likewise for plugins in the official marketplace.